A Claude Code plugin can be listed in `enabledPlugins`, come from a marketplace that Claude Code knows, and still not be installed. What decides installation is the source of the plugin together with the settings file in which it is enabled. Knowing the marketplace is a different step with its own key: `extraKnownMarketplaces` registers marketplaces by name, and an entry in it is no guarantee that the plugins enabled from that marketplace install.